**Q: Our weekly digest from regulatory-legal is too long. If I tighten the materiality threshold, the items that get cut can still be found later, can't they?**

They can. According to the customize skill in the regulatory-legal plugin of Anthropic's claude-for-legal repository, tightening the materiality threshold, the setting that filters which regulatory changes get surfaced, shortens the digest without making the dropped items unsearchable. The skill's example explanation reads:

> "`/reg-feed-watcher` digest will be shorter — items below the new threshold will drop from the weekly digest but stay searchable."

To make the adjustment, run `/regulatory-legal:customize` and pick the materiality threshold. The skill has Claude show the current value, explain this effect and confirm before writing the new setting.